Claude Fable 5 can be kept from overplanning on ambiguous tasks with a short prompt. It tells the model to act once it knows enough, to leave settled facts and user decisions alone, and to recommend instead of surveying. Thinking blocks are exempt.

```text
When you have enough information to act, act. Do not re-derive facts already established in the conversation, re-litigate a decision the user has already made, or narrate options you will not pursue in user-facing messages. If you are weighing a choice, give a recommendation, not an exhaustive survey. This does not apply to thinking blocks.
```